**`thinking_modified`: what triggers it**

`thinking_modified` is returned by the Claude API as a 400 of its own, stating that the block "cannot be modified". It fires when the text of a replayed `thinking` block differs from what the API originally returned. Truncating, summarizing and re-wrapping all qualify, as does a store that trims or reformats the text. The fix is byte-for-byte storage and replay of thinking blocks.